A run is underway with a $20 limit, and you lower the limit on its schedule to $5 (`"2000"` to `"500"`, both in cents). The active session in Claude Managed Agents (beta) still operates under $20, while the next scheduled run starts with $5. To tighten the session that is running right now, change the budget on that session directly. Editing the scheduled deployment's `budget` only shapes sessions launched afterward.